On Claude Platform on AWS, 14 models are listed for keep-tail compaction, the Messages API beta that replaces older turns with a summary and retains recent turns verbatim. They are Claude Fable 5.2, 5.1 and 5; Claude Opus 5.6, 5.5, 5, 4.8, 4.7 and 4.6; Claude Sonnet 5.6, 5.5, 5 and 4.6; and Claude Haiku 5.5. Relative to the Claude API's list, what is missing is Mythos 5.2, Mythos 5.1, Mythos 5 and Mythos Preview.